Enterprise Frontier Safeguards costs nothing from Anthropic. The beta, known as EFS, gives eligible organizations Zero Data Retention on Claude's most capable models using their own bucket, and it leaves three things exactly as they were: model behavior, API pricing, and rate limits. The bucket itself is billed by your cloud provider in the usual way, and that bill for storage includes reads, writes, and data egress.